An engineer at an insurance software firm runs two very different jobs through Claude. One tags incoming emails; the other untangles a long incident report. She doesn't want the same amount of work spent on both.

Effort is the Claude Platform setting for this. Anthropic describes it in one line: "Choose how hard Claude works on a task." The engineer can therefore pick a level per job instead of accepting one behavior everywhere. Customers quoted on the Claude Platform page refer to levels including medium, high, and a lowest setting. One of them reported that in its testing Claude Opus 5.5 at medium effort matched Opus 5 on high effort while using 20 to 25% fewer output tokens. That result is the customer's own, but it shows what the setting lets teams compare.